A yoga studio owner would like two regular check-ins on her business: one to plan the days ahead and one to see how they went. She asks whether Claude can cover both ends of the week.

The business-pulse skill in Anthropic's Small Business plugin has two scheduled presets for its report, the pulse:

- Monday runs at the start of the week. It is a full, forward-looking pulse covering what's coming and what needs attention.
- Friday runs at the end of the week. It is a recap of what moved, what closed and what slipped.

Both come from the same skill with different framing. The studio owner would use the Monday preset for planning and the Friday preset for review. The skill tells Claude to offer such a cadence once, after a pulse the owner found useful.